A finance analyst who tracks his company's software costs hears that the AI assistant in Slack has started reading entire channels before it replies. His first thought is that more reading could eat into the team's allowance or push it toward a spending cap.

Anthropic addressed this when it announced the beta update to Claude Tag on August 13, 2026. With that update, Claude Tag began using context from across the whole Slack channel, its memory, and standing instructions to decide whether to respond. The changelog stated: "The extra context doesn't currently count toward usage or spend limits on any plan."

So, as of August 13, 2026, the additional context did not count against either kind of limit, whichever plan the company held. The analyst should record the word "currently" along with the date, since the statement described the situation at the time of the announcement.